Tickets for a stadium concert go on sale at noon, and the venue's Java site offers an AI assistant that helps fans compare seating. Looking at the handler, an engineer sees that each fan's first message defines the assistant from scratch: same name, same model, same instructions, every time.

That pattern is a pitfall in Claude Managed Agents. Agents are persistent, so `client.beta().agents().create` does not belong in the request path. The fix in the Java SDK has three steps:

1. Create the agent once, during setup.
2. Save the ID that the call returns, available as `agent.id()`.
3. Pass that saved ID with `.agent(...)` in every later `client.beta().sessions().create` call.

The handler then creates only sessions. For the setup step, the recommended route is to define the agent in a version-controlled file and sync it with `ant apply`. In-code creation serves cases that require programmatic provisioning.